**Scope of the "Rate chats" setting**

On Claude Team and Enterprise plans, "Rate chats" is an organization setting. A Primary Owner or Owner changes it for the organization, and what it governs is the ability of that organization's members to submit feedback. The feedback it covers is the thumbs up / thumbs down rating that is sent to Anthropic.